**Two Pydantic classes: which one goes to `output_format`?**

*I've written a class for a single invoice row and another for the whole invoice. Do I give Claude both?*

Give it the parent only. With structured outputs in the Anthropic Python SDK, the row class reaches the schema because the parent refers to it as a list:

```python
import anthropic
from pydantic import BaseModel


class LineItem(BaseModel):
    description: str
    quantity: float
    unit_price: float


class Invoice(BaseModel):
    invoice_number: str
    line_items: list[LineItem]


client = anthropic.Anthropic()
invoice_text = "Invoice #12345\n2 widgets at $150.00 each\n1 setup fee at $200.00"

response = client.messages.parse(
    model="claude-opus-5-6",
    max_tokens=4096,
    output_format=Invoice,
    messages=[
        {"role": "user", "content": f"Extract invoice data from: {invoice_text}"}
    ],
)
```

`LineItem` defines one record, `line_items: list[LineItem]` says that the record repeats, and `Invoice` is the single class passed to `client.messages.parse()`.